Archive a Dream on Google Cloud (Anthropic managed) is an empty-body POST to `claude.googleapis.com` that authenticates with a gcloud access token and carries the project and workspace in the URL. It irreversibly hides a `completed`, `failed`, or `canceled` dream, an asynchronous job that reorganizes a memory store, from the default list. Claude's Dreams API is in research preview.

```bash
curl https://claude.googleapis.com/v1/projects/$ANTHROPIC_GOOGLE_CLOUD_PROJECT/locations/global/workspaces/$ANTHROPIC_GOOGLE_CLOUD_WORKSPACE_ID/invoke/v1/dreams/$DREAM_ID/archive \
    -X POST \
    -H 'Content-Length: 0' \
    -H 'anthropic-version: 2026-10-21' \
    -H 'anthropic-beta: dreaming-2026-04-21' \
    -H "Authorization: Bearer $(gcloud auth application-default print-access-token)"
```